# Troubleshooting MCP Apps: Missing UI, Blocked Scripts, Unavailable Devices

MCP Apps are interactive HTML interfaces that a Model Context Protocol (MCP) server provides and a host renders in the conversation. Web hosts typically place the HTML in a sandboxed iframe. The entries below map common symptoms to the setting or rule worth checking.

**The tool returns output but no interface appears.** Check the tool description for a `_meta.ui.resourceUri` field that points to a `ui://` resource. The host fetches that resource from the MCP server, so confirm that the server provides it and that it contains an HTML page.

**The host requests the UI resource before any tool call.** This is allowed behavior. A host can preload the resource named in `_meta.ui.resourceUri`, which makes features like streaming tool inputs to the app possible.

**An external script or resource doesn't load.** The `csp` entry in the resource's `_meta.ui` object controls which external origins the app can load from. Either specify the origin in `_meta.ui.csp`, or bundle the JavaScript and CSS with the HTML page, as apps often do for simplicity.

**The microphone or camera isn't available.** These are additional capabilities. The UI resource requests them through `permissions` in its `_meta.ui` object.

**Code that touches the parent page or the host's cookies fails.** The sandbox is working as designed. The host controls the iframe, and an MCP App can't access the parent page, steal cookies or escape its container. That guarantee is the reason hosts can safely render third-party apps without trusting the server author completely.